At a factory where all web traffic passes through a corporate proxy, Henrik added the proxy address to the JSON that his settings service sends to Claude Desktop. Nothing changed. The service is a bootstrap server, the HTTPS endpoint that returns each user's configuration, and its response can't set `egressProxyUrl` or `egressProxyPacUrl`. The app may need the network proxy just to reach that endpoint, so it reads both keys only from device management or the local configuration file. Henrik should place them there. Two more keys on his list are also ignored in a bootstrap response. Claude Desktop reads `deploymentMode` from the device only, and it reads `disableWslSessions` from an MDM (device management) profile only.